A support team runs a log-investigation bot that lets Claude ask for shell commands on a diagnostics machine. Most sessions are cheap, but a few cost far more, and those turn out to be the ones in which the bot printed whole log files.

The bot uses the Claude bash tool, and its fixed definition cost is only part of the bill. Command output on stdout and stderr, error messages, and the contents of large files all consume further tokens when the application sends them back in a `tool_result` block. The application controls that block, so it can shorten the text first. This Python helper keeps the first 100 lines:

```python
def truncate_output(output, max_lines=100):
    lines = output.split("\n")
    if len(lines) > max_lines:
        truncated = "\n".join(lines[:max_lines])
        return f"{truncated}\n\n... Output truncated ({len(lines)} total lines) ..."
    return output
```